# Lookup table: tasks with an unexpected scope requirement

On an Enterprise Admin API key for Claude Enterprise, each scope grants a set of permissions, and the name often reveals its job. The tasks in this table are ones where the name alone can mislead.

| Task | Scopes that allow it |
| --- | --- |
| Assign the `managed` role when changing a member's role | `write:members` and `write:rbac_groups` |
| Assign the `managed` role on an invite | `write:members` and `write:rbac_groups` |
| Assign groups on an invite | `write:members` and `write:rbac_groups` |
| Read the IP allowlist (beta) | Any one of `read:ip_allowlist`, `write:ip_allowlist`, or `read:org_audit` |
| Call Connectors API `GET` endpoints (beta) without a Connectors scope | `read:org_audit` or `read:compliance_org_data` |
| Read who made a Security posture attestation | `read:org_audit`, or `read:compliance_user_data` plus `read:compliance_org_data` |

## Reading the rows

The first three rows share one pair. `write:members` changes roles and creates invites, yet it cannot assign the `managed` role or put groups on an invite until `write:rbac_groups` joins it.

A write scope appears in the IP allowlist row because `write:ip_allowlist` reads the list in addition to replacing it. Among the write and delete scopes, it alone covers reading.

The audit scope, `read:org_audit`, includes two beta areas: all Connectors API `GET` endpoints and the IP allowlist read endpoint.

Security posture is one of the records read through the Compliance API. In the last row, neither Compliance API scope is enough without the other, and both work only while the Compliance API is on. Either route reveals the attester only where the endpoint returns that information for the organization.